The MCP specification repository

The official specification repository for the Model Context Protocol (MCP) is hosted on GitHub and defines the complete list of MCP message types. It is the authoritative reference for how MCP should work. The repository stands apart from the repositories of the various MCP SDKs, such as the Python SDK and the TypeScript SDK, each of which is kept separately from the specification.